`x-amzn-requestid` holds the AWS request ID on a Claude Platform on AWS response. It is the primary identifier, and AWS CloudTrail indexes it, so it is the value to use in AWS tooling or in a conversation with AWS support. Every response also carries a secondary header, `request-id`, which holds the Anthropic request ID and is the one to give Anthropic support.